A fitness coach named Tomasz is preparing a spring launch on Kajabi. His list is long: a new program, a run of emails, a page to send people to, a blog post and a refresh of the wording on his site. He wants to know how much of it Claude could take on.

The Kajabi connector for Claude covers each item. Its marketplace listing says Claude can build courses and coaching products, draft email broadcasts and sequences, publish blog posts and landing pages, manage offers, search contacts and products, and update a site's theme content. Tomasz can therefore ask Claude to build the coaching product, draft the email sequence, publish the landing page and the post, and update the theme content. The verbs matter when he plans: the listing uses "draft" for emails and "publish" for blog posts and landing pages.